An e-commerce review aggregator hard-coded one "too big" check of 128 MB for everything it sends to Claude. Now the check blocks a 200 MB overnight batch, while a 40 MB request to a Managed Agents session endpoint passes the check and still fails.

The first-party Claude API sets the maximum request size per endpoint:

| Endpoint | Maximum request size |
| --- | --- |
| Messages, Token Counting | 128 MB |
| Message Batches API | 256 MB |
| Files API | 500 MB |
| Sessions, Agents, Environments (beta) | 32 MB |

A request over its limit gets a 413 `request_too_large` error. The 200 MB batch fits under the Message Batches API's 256 MB, so the local check was rejecting it needlessly. The 40 MB Sessions request exceeds 32 MB, which explains the 413. The fix is a separate threshold for each endpoint. These figures hold for the first-party Claude API; cloud platforms have their own limits.